Yuki opened a pull request from her laptop, then let a Claude Code cloud session make the follow-up fix. She wonders whether she still fills one of the two required approver places now that she didn't type the latest commit.

Under Claude Approvals, an author with write access can count toward a rule's `seats` requirement without approving, in a set that includes them. That can continue when the push comes from a cloud session, on a pull request that the person opened. The session has to make and sign the latest commit, and push it with her github.com account.

The exception is a pull request that changes a protected file, which is a file that controls how pull requests are reviewed. Examples are policy files, `.claude/classifiers/`, the root `REVIEW.md`, `.gitattributes`, and `CODEOWNERS`. If Yuki's pull request changes one of those, she doesn't count this way.